The `identity_token` block inside a Workload Identity Federation profile's `authentication` object is optional. It tells the Claude SDK where to find the JWT issued by the identity provider. When a profile omits it, as below, the SDK falls back to the `ANTHROPIC_IDENTITY_TOKEN_FILE` or `ANTHROPIC_IDENTITY_TOKEN` environment variable.

```json
{
  "version": "1.0",
  "authentication": {
    "type": "oidc_federation",
    "federation_rule_id": "fdrl_...",
    "service_account_id": "svac_..."
  },
  "organization_id": "00000000-0000-0000-0000-000000000000",
  "workspace_id": "wrkspc_..."
}
```